Kwame, an accountant, receives a percentage in an automated report and cannot tell how it was reached. He rebuilds each ratio in a spreadsheet before he trusts it.

What he wants appears in the Claude Cookbook recipe "Using Haiku as a sub-agent", a Python example that uses Claude Haiku 5.5 as a sub-agent, meaning a helper model that extracts information from Apple's earnings PDFs. In the recipe's sample output, the Claude Haiku 5.5 sub-agent for Q3 FY2023 calculated a derived metric, gross margin, and showed its work. It gave the formula and then the figures, in millions of dollars:

```
Gross margin = (Total net sales − Total cost of sales) / Total net sales
Q3 FY2023: ($81,797 − $45,384) / $81,797 = 44.5%
Q3 FY2022: ($82,959 − $47,074) / $82,959 = 43.3%
```

With the inputs written out, Kwame can match net sales and cost of sales against the statement and repeat the division in seconds.